**What `user.message` leaves untouched**

A `user.message` event isn't a confirmation in Claude Managed Agents sessions with async tools (beta, header `managed-agents-2026-04-01`). Sending one neither allows nor denies a call, so a call waiting on your confirmation still needs it. The message also doesn't close a call or end a script. There is an exception to that second rule: after some stops, a message can close calls or end scripts.